**Some Claude examples control reasoning with a number and others with a word like "high." Are these two spellings of the same knob?**

They belong to two different modes. The number is `budget_tokens`, used by extended thinking, a deprecated setting for earlier Claude models in which you fix the thinking budget yourself:

```python
thinking={"type": "enabled", "budget_tokens": 10000}
```

The word is an effort level, used by adaptive thinking, where `output_config.effort` sets the depth:

```python
thinking={"type": "adaptive"},
output_config={"effort": "high"},
```

Both snippets are Python SDK arguments that Claude Sonnet 4.6 accepts. A budget shouldn't be translated into a level; compare levels on your own evaluations. Claude Haiku 4.5 and Claude Opus 4.5 offer only the budget form, while Claude 4.7 and later models return a 400 error for `"enabled"`.